**New here: which roles are our admins allowed to edit?**

I just pulled our role list from the Claude API for the first time. How do I spot the ones my organization can modify or remove?

**Answer:** Look for roles whose `source.type` is `"custom"`. The organization's administrators can change and delete an RBAC Role marked that way. In the response from List RBAC Roles (`GET /v1/organizations/rbac_roles`), the relevant part of such a role reads:

```json
"source": {
  "type": "custom"
}
```

Match the value `"custom"` exactly, because more `type` values may be added. The endpoint belongs to the beta organization API and is available to Claude Enterprise organizations only.